**Is `"drop_block"` usable with any thinking configuration on the Claude API?**

It isn't. `"drop_block"` is a value of `prefix_mismatch_behavior`, the field that controls how a request handles replayed `thinking` blocks that fail the prefix check (the test that the conversation before a block is unchanged), and it needs `adaptive` thinking.

That condition decides which fix you can use. Take a conversation where two Claude models each have their own `system` or `tools`, and one runs the prefix check on the other's blocks. On `adaptive` thinking, that model's requests send `"drop_block"`. On any other thinking setup, the route is a single shared `system` and `tools` plus a one-time deletion of all earlier thinking. Record that deletion, or the next turn re-sends the same blocks.